Finding a local place to eat and ordering from it by talking with Claude is the job of a plugin named Order by Cash App. The plugin appears in the Claude marketplace on claude.com, where its listing says that it "brings local food ordering into Claude." Both the discovery of food spots and the order itself happen through conversation.